**A copied project ignores its house style**

Dele edits a trade newsletter. His "Weekly issue" project reappeared in Claude Desktop after the company's new third-party (3P) configuration went live, yet new tasks don't follow its style rules, and the links he had saved are gone.

The project came through the automatic copy of earlier third-party sessions, which brings work stored on the computer under a previous third-party configuration. In Claude Desktop 20.12914.0 or later, new tasks use a copied project's instructions immediately, except when the project was already on this computer. On an earlier version, the instructions wait until he accepts them. The same wait applies to a project that an earlier version copied, even after he updates.

Dele therefore needs to accept the project's instructions if they are still waiting. The links are a separate matter: the copy never brings a project's links, so he adds them again.